**Troubleshooting: a server listed in the MCP Registry looks harmful**

*Situation.* A user finds a Model Context Protocol (MCP) server that appears malicious or spammy and asks how it could be listed in the MCP Registry, the official metadata repository for publicly accessible MCP servers (currently in preview).

*Why a listing is not a code review.* The registry's focus is hosting metadata and authenticating namespaces, which are the reverse DNS prefixes in names like `io.github.username/server`. Scanning the actual server code for security problems is left to the broader ecosystem. A listing confirms that the server comes from its claimed source, and the registry's own role does not extend to scanning what the server runs.

*Who covers which part.*

| Concern | Party | What it does |
|---|---|---|
| Vulnerabilities in the package | Package registries such as npm, PyPI and Docker Hub | Run their own security scanning and vulnerability detection |
| Further vetting or reputation | Downstream aggregators and marketplaces | Can add security checks, ratings or curation |
| A spam or malicious entry | MCP Registry maintainers | Can remove the server manually |

*Reading the table.* For a server installed from a package, the metadata names where the package is located, and that package registry is the one whose scanning applies. For a server found through a marketplace, extra checks are something the marketplace can implement, so whether they exist depends on that marketplace. For the registry entry itself, manual takedown is the available mechanism, and the MCP Registry's Moderation Policy sets out what content the maintainers remove.